A ski-resort operator never runs Helm directly; Argo CD applies everything from Git. The engineer retiring the old link between Claude and the lift-status service sees removal steps ending in a Helm command and wonders what to do instead.

For a replaced MCP tunnel marked "This is a beta tunnel" in Claude Enterprise, installs on Argo CD or `kubectl apply` drop `helm uninstall` and the `&&` before it. On Argo CD, automated sync is turned off first. Then:

```bash
kubectl -n mcp-tunnel scale deployment/mcp-tunnel --replicas=0
kubectl -n mcp-tunnel wait --for=delete pod --timeout=330s \
  -l app.kubernetes.io/instance=mcp-tunnel,app.kubernetes.io/component=gateway
```

Once the pods are gone, Argo CD users delete this install's Application, and `kubectl apply` users delete the resources in this install's manifests from the cluster. The commands use the old install's name (`mcp-tunnel` by default), because `mcp-tunnel-3` is the new install.